**Escalating a hard turn to Claude Opus 5.5: which reasoning arrives**

A router that escalates difficult turns to Claude Opus 5.5 keeps earlier reasoning or loses it depending on where the conversation began. Starting points that carry over are Claude Haiku 5.5, Claude Sonnet 5.5, Claude Opus 5 and earlier Opus, Sonnet and Haiku models. Conversations from a Claude Fable or Claude Mythos model do not carry over, because Claude Opus 5.5 cannot read those `thinking` blocks. From Claude Fable 5.1, for instance, the Claude API answers 200 in both `prefix_mismatch_behavior` modes and drops the blocks as `model_binding_mismatch`, the mark of a downgrade.